A product manager at a logistics startup is filling in a comparison sheet of Claude models for her team. She already has one column done, the knowledge cutoff, which is the date up to which each model's training data runs: June 2026 for Claude Sonnet 5.5, May 2026 for Claude Opus 5, July 2025 for Claude Haiku 4.5. The cutoff alone does not tell her enough about each model, and she has been piecing the rest together from forum posts.

The place to go is the Models overview page in the Claude Docs, where Anthropic provides more detailed information about its models. She can keep the cutoff dates as a reminder that a model may not know about events after that point, and turn to Models overview for the fuller picture.